A developer at a furniture retailer is adding a chat assistant to the online store. The company already pays for its servers through Google Cloud, and she wants to send ordinary Claude API requests while the charges land on that same bill. She is unsure what to do first.

Claude Models on Google Cloud (Anthropic managed) matches this goal. Anthropic operates the Claude API in this offering, requests keep the Claude API format, and billing runs through Google Cloud Marketplace. Getting started has two stages in a fixed order: set up your account, then make your first request.

For the account stage, she looks in the Google Cloud console for the option labeled **Anthropic managed**. This offering uses a new Anthropic organization for her project. The first request follows: it goes to `claude.googleapis.com`, with `model` in the request body and an `anthropic-version` header.